# Worked Example: Placing the Tables in an Initiation Report

Suppose Claude is running Task 5 (Report Assembly) of the initiating-coverage skill, from the equity-research plugin in the anthropics/financial-services repository, and plans a report with 14 tables.

**Getting the data.** The skill rules out manual copy and paste. Claude is to open the financial model, the Task 2 .xlsx file that includes Task 3's tabs, with the XLSX skill and create Word tables with the DOCX skill. The Task 1 research and Task 3 valuation .md files are opened with the Read tool. The skill calls this route efficient and reproducible, and says it keeps data flowing correctly into the final report.

**Seven mandatory tables.** These are the Page 1 financial summary, the full income statement (40-50 line items), revenue by product (20-30 rows), revenue by geography (15-20 rows), comparable companies with a statistical summary, DCF (discounted cash flow) assumptions, and the scenario comparison.

**Seven more.** The checklist asks for 5-13 additional tables, so seven fits. Supporting tables that don't fit in the main sections go under "Additional Tables" in the appendices (pages 41-50, built in Phase E), along with extended financial projections and detailed assumptions tables. The other appendix heading is "Data Sources & References".

**The Page 1 table in context.** Its years are labelled "A" for actual and "E" for estimate, as in 2024A and 2025E. It shares the page with the "INITIATING COVERAGE" header, a thesis-focused title, a complete rating box, the stock price chart (Figure 1) and 3-4 ■ bullets, each a bold header followed by 3-5 sentences.

**Saving.** The DOCX skill also inserts the Task 4 .png charts and saves `[Company]_Initiation_Report_[Date].docx`.